# Questions and answers on MCP tool handlers in TypeScript

The answers draw on the remote HTTP scaffold of the `build-mcp-server` skill, in the mcp-server-dev plugin of anthropics/claude-plugins-official. MCP is the Model Context Protocol.

**What does a complete tool registration look like?** Here `server` is an `McpServer`, `z` is zod, and `upstreamApi` represents the wrapped service.

```typescript
server.registerTool(
  "search_items",
  {
    description: "Search items by keyword. Returns up to `limit` matches ranked by relevance.",
    inputSchema: {
      query: z.string().describe("Search keywords"),
      limit: z.number().int().min(1).max(50).default(10),
    },
    annotations: { readOnlyHint: true },
  },
  async ({ query, limit }, extra) => {
    const results = await upstreamApi.search(query, limit);
    return {
      content: [{ type: "text", text: JSON.stringify(results, null, 2) }],
    };
  },
);
```

`inputSchema` is an object of zod fields, `readOnlyHint` marks a tool that only reads, and the result is a `content` array of text items.

**What is `extra` for?** It holds `extra.signal`, an AbortSignal. A handler with a long loop should check it to support cancellation.

**How can one handler run many different actions?** The skill's search + execute pattern pairs a discovery tool, `search_actions`, with `execute_action`, whose inputs are `action_id: z.string()` and `params: z.record(z.unknown())`. That handler finds the ID in a catalog of actions and throws an "Unknown action" error when there is no match. It then validates `params` against the entry's `paramSchema`, dispatches the action and returns what came back.

**How is a handler tested from a script?** The MCP Inspector's CLI mode covers CI and smoke tests:

```bash
npx @modelcontextprotocol/inspector --cli http://localhost:3000/mcp \
  --transport http --method tools/call --tool-name search_items --tool-arg query=test
```

Running `npx @modelcontextprotocol/inspector --cli http://localhost:3000/mcp --transport http --method tools/list` lists the server's tools.